**Q: Can I trust `show_cleared_reads` to list exactly which files my agent lost?**

Mostly, with one known limit. `show_cleared_reads(result, keep)` is a Python helper in the Claude Cookbook context engineering notebook. Tool-result clearing swaps results older than the last `keep` tool uses for placeholders, so the helper reconstructs the order of tool uses and marks any file read outside that surviving window as cleared.

It considers only the boundary of the last clearing event:

```python
clearing_events = [e for e in result.events if e["kind"] == "clearing"]
last_clear_turn = clearing_events[-1]["turn"]
```

If clearing fires multiple times in a session, files that were cleared and then re-read may be misclassified. The helper returns early with a message when the session had no file reads or when clearing never fired.